**Which response field flags an enum value with the wrong casing?**

*I want an alert on it for Claude Haiku 4.5.*

The response status carries no such signal. When structured outputs on a Claude 5.5 or earlier model, Haiku 4.5 included, returns a string `enum` or `const` value whose capitalization differs from your schema, the response completes normally: no error and no special `stop_reason`. This is true of both JSON outputs and strict tool use.

The change typically hits the first letter of a word that follows a space. Given this schema, Claude might return `"Conversation Topic 3"` with a capital T:

```json
{
  "type": "string",
  "enum": ["Conversation Topic 1", "Conversation Topic 2", "Conversation topic 3"]
}
```

An alert has to inspect the value itself. For normal handling, compare enum values case-insensitively.